An agent overwrites a good set of project notes with a worse one, and the developer wants to see what happened and go back. In Claude Managed Agents this is possible when the notes sit in a memory store (public beta), because each mutation left behind an immutable snapshot. The sequence of snapshots serves as an audit trail, and a particular point in time can be rolled back to or redacted. The snapshots are named memory versions (`memver_...`).